Priya, a platform engineer at a hospital supply firm, sent one request that changed several Claude settings for a Slack workspace, and it came back with an error. She started writing cleanup code to work out which changes had landed and undo them.

The cleanup is unnecessary for a refused value. Update Slack Workspace, the beta Claude API endpoint for a workspace's Claude Tag settings (`POST /v1/organizations/claude_tag/slack_workspaces/{id}`), works on an all-or-nothing basis: when any value is refused, none of the settings in that request is stored. Consider this body:

```json
{"settings": {"enabled": true, "instructions": "Keep replies short."}}
```

If either value were refused, neither `enabled` nor `instructions` would be saved. Priya can correct the refused value and send the full set of changes again.